**Turning a client request into a tracked Wealthbox process**

Client service request tracking is one of the advisor workflows that the Wealthbox plugin for Claude provides for Wealthbox CRM. A request from a client becomes a tracked, multi-step Wealthbox service process, and the complete client relationship informs that process. Among the plugin's five skills, the one that performs this conversion is `manage-client-service-request`.